A PHP developer at a campground reservation site has a colleague's Python snippet that manages the company's Claude organization. He needs to find the same functions in his own language, and a teammate wants them from the command line.

These functions belong to the Claude Platform Admin API, and each SDK groups its endpoints under an organization namespace spelled to suit the language:

| Where | Entry point |
| --- | --- |
| SDK general form, as in Python | `client.organization` |
| PHP | `$client->organization` |
| C# and Go | `client.Organization` |
| Java and Rust | `client.organization()` |
| `ant` CLI | `ant organization` |

So where the Python snippet begins with `client.organization`, his PHP begins with `$client->organization`, and the teammate's commands start with `ant organization`. The SDK's default client reads an Admin API key from `ANTHROPIC_API_KEY` or an access token from `ANTHROPIC_AUTH_TOKEN`.